# Questions from a Windows rollout of the Claude Desktop on 3P status line

These questions come up when an organization deploys a status line, one line of its own text above the message box, to Windows devices running Claude Desktop on third-party (3P). The program is set in the `sessionStatusLine` key, and the log is `main.log` on each device.

**One laptop logs `sessionStatusLine.platformOverrides ignored`. What should we do?**
That laptop runs a Claude Desktop version before 4.16336.0. Update the app there.

**New users say the line is missing at first and then appears. Why?**
For a few minutes after a user first opens Claude Desktop, a `.ps1` script can be slow to start and can run into the 10-second limit. A `.cmd` or `.exe` file starts faster. When the line arrives after a later turn ends or the app regains focus, no fix is required.

**The log doesn't mention `sessionStatusLine` at all. Is that good news?**
It isn't conclusive. Empty output from the program goes unlogged, and a key that hasn't reached the app leaves no entry either. Restart Claude Desktop, then check which configuration source applies.

**How can we tell what the script really prints, errors included?**
Paste the following into a new PowerShell window. It starts a `.ps1` script with Claude Desktop's options and module path, then reports the exit code:

```powershell
Set-Location "$env:SystemRoot\System32"
$env:PATH = "$env:SystemRoot\System32;$env:SystemRoot;$env:SystemRoot\System32\WindowsPowerShell\v1.0"
$env:PSModulePath = "$env:SystemRoot\System32\WindowsPowerShell\v1.0\Modules;$env:SystemRoot\System32\WindowsPowerShell\v1.0\Modules"
'{"session_id":"test","cost":{"total_cost_usd":1.24}}' | powershell.exe -NoProfile -NonInteractive -ExecutionPolicy Bypass -File "C:\Program Files\Example\status-line.ps1"
"exit code: $LASTEXITCODE"
```

Replace the example path with the location of your own script.